Of the four jobs in a genealogy app's GitHub Actions workflow, just one talks to Claude, summarizing scanned family letters for a demo page. The developer wants that job to be the one that proves its identity to Anthropic.

Workload Identity Federation (WIF) starts from a GitHub-signed identity token, which the workflow exchanges for a short-lived Anthropic access token to call the Claude API. GitHub issues that token only to jobs that explicitly request it, so the `id-token: write` permission is required. It can be declared for the whole workflow or for a single job, and the job level fits here:

```yaml
jobs:
  call-claude:
    runs-on: ubuntu-latest
    permissions:
      id-token: write
      contents: read
```

Placing the same `permissions:` block at the top of the file grants it at workflow level. Either way, the developer needs a repository where they can edit workflow files and grant `id-token: write`.